**Looking for the call limit on Claude Managed Agents**

A real-estate listings company hosts its neighborhood-report agent on Claude Managed Agents. An engineer wants the agent's everyday model to get planning help from a stronger one. A colleague's Messages API snippet shows a tool entry with limits on call count and output length, so he tries to find the same spots in the agent's configuration.

The feature is the advisor tool, currently in beta, in which a faster executor model consults a higher-intelligence advisor model. Its setup differs by product. On the Messages API, it is an entry of type `advisor_20260301` in the request's `tools`, and that entry accepts `max_uses` and `max_tokens`. On Managed Agents, the engineer sets `advisor` inside the agent's `multiagent` block instead. Neither `max_uses` nor `max_tokens` exists there, so the colleague's two limits have no counterpart to copy over.